# Troubleshooting: a Bedrock client fails at startup after upgrading to version 1

**Applies to:** `AnthropicBedrock` and `AsyncAnthropicBedrock`, the Bedrock clients of the Anthropic Python SDK, after moving from `0.x` to version 1.

## Symptom 1: `ValueError` when the client is constructed

**Cause.** No AWS region could be found. In `0.x` the client logged a warning and fell back to `us-east-1`. Version 1 requires a region and raises the error at construction time, before any request is made.

**Diagnosis.** Go through the places the client looks, which it consults in this order:

1. The `aws_region=` argument.
2. The `AWS_REGION` / `AWS_DEFAULT_REGION` environment variables.
3. The boto3 session configuration for the profile given as `aws_profile`. Earlier versions ignored the profile argument when looking up the region.

**Fix.** Supply a region through any one of them. To keep the region that used to be implicit, state it:

```python
# 0.x: implicitly us-east-1 if nothing was configured
client = AnthropicBedrock()

# version 1
client = AnthropicBedrock(aws_region="us-east-1")
```

Exporting `AWS_REGION` or setting a region in the AWS profile also works.

## Symptom 2: client setup code cannot find `anthropic.Transport` or `anthropic.ProxiesTypes`

**Cause.** This one is SDK-wide and has nothing to do with the region. Version 1 moved its HTTP layer to `httpx2`, an API-compatible fork of `httpx`, and removed these two aliases together with `anthropic._types.AsyncTransport` and `anthropic._types.ProxiesDict`.

**Fix.** Refer to the library's own types: `httpx2.BaseTransport` for a transport, `httpx2.AsyncBaseTransport` for an async one, and `httpx2.Proxy` (or a proxy URL string) for a proxy.